If the constructor call is empty, where does an Anthropic SDK client find the credentials for the Claude API? It resolves them from environment variables or from the active profile, taking the first match in a fixed five-tier ranking known as credential precedence. Workloads using Workload Identity Federation, which trades an identity provider's token for a short-lived Anthropic one, may rely on that lookup or skip it by supplying explicit credentials at construction. Constructor arguments rank highest, and `ANTHROPIC_API_KEY` ranks above the federation variables.